**Showing the price of a model change before it happens**

Changing models mid-session in Claude Code means the conversation gets sent again, this time to the new model, and that has a cost. To report the cost in advance, a hook needs the size of the context, whether the current prompt cache is still warm, the cache lifetime, a dollar estimate, and the rate behind the estimate. Claude Code supplies those as `context_tokens`, `prompt_cache_warm`, `cache_ttl`, `estimated_cache_write_usd` and `pricing`, respectively. All five are part of the input to the PreModelSwitch event, available from v2.1.251, which fires before a switch that the user or a client requested.